The `build-zoom-team-chat-app` skill, part of the partner-built Zoom plugin in Anthropic's knowledge-work-plugins repository, opens with a warning marked critical. It says Zoom Team Chat has two integration types that are not interchangeable: the Team Chat API, called the user type, and the Chatbot API, called the bot type. In the skill's words, "If you choose the wrong type early, auth/scopes/endpoints all mismatch and implementation fails."